A student teacher running her first small groups wants to spot the typical wrong turns quickly while circulating, without hunting through dense text for them.

The math teacher plan defined by the `k12-lesson-differentiation` skill, in the GitHub repository anthropics/k12-teacher-skills, gives those notes a fixed, visible home. Right after the Tier Design table, which compares the Below, At and Above groups, comes ONE `callout` block in note style holding the misconception watch.

Each entry pairs an error pattern with a teacher prompt for responding to it, and it is limited to at most 2 sentences for each tier that needs one. The instructions to Claude say these notes must never be buried in the table or in a paragraph. She can therefore look directly beneath the table to find what to watch for and what to say.